**What changes once a connector request has been answered**

After a decision on a Claude Enterprise member's request for a directory connector, the record shows the outcome, which decision produced it, when it happened and who made it. The outcome is a `status` such as `"approved"`, and the other three are `resolution_id`, `resolved_at` and `resolved_by`. Requests answered by one decision share a `resolution_id`, so the `resolution_ids[]` query parameter lists the members that decision answered. These fields come from List Connector Request Requesters in the Claude API's Connectors API, a beta that requires `anthropic-beta: ce-connectors-2026-09-16` and excludes organizations with HIPAA readiness enabled.